Suppose a tool on Claude Platform on AWS first lists models and then looks one up by ID. The lookup, `GET /v1/models/{id}`, requires the IAM action `aws-external-anthropic:GetModel`, while the listing, `GET /v1/models`, requires `aws-external-anthropic:ListModels`, so the tool's policy has to allow both. Calls to either route are treated by CloudTrail as Data events (data-plane), not Management events (control-plane).